Concatenating deltas by hand, meaning the partial pieces that stream events carry, is the approach to avoid when a PHP program needs Claude's finished message. A finished message has more than text: it has the stop reason, token usage and tool input in parsed form. The Anthropic PHP SDK builds all of that when each event is fed to `Anthropic\Lib\Streaming\MessageAccumulator`.

```php
use Anthropic\Lib\Streaming\MessageAccumulator;

$accumulator = MessageAccumulator::forMessages();
foreach ($stream as $event) {   // $stream from $client->messages->createStream(...)
    $accumulator->accumulate($event);
}
```

Once `isComplete()` confirms the stream finished, `message()` returns the result.